**If the host running my Claude Platform MCP tunnel containers dies, I lose access to my servers. Do I create a second tunnel for redundancy?**

You can get availability by replicating the stack you already have. A tunnel stack is the pair of containers that attaches your network to a tunnel: the proxy, which routes requests to your MCP servers, and cloudflared, which holds the outbound connection. That same stack can be replicated across hosts.

The constraint runs in the other direction. One stack serves exactly one tunnel, so the replicas on your various hosts are all serving that single tunnel, and a stack isn't shared among several tunnels. Keep in mind that MCP tunnels on Claude Platform are in research preview.